Most of the code in a bicycle-shop parts finder is no longer about bicycles. It sends a request to Claude, reads the reply, runs a supplier lookup, feeds the result back, and repeats until an answer emerges. The developer wonders if moving from Anthropic's PHP SDK to the `ant` CLI or a framework library would remove that plumbing.

It would not. The `ant` CLI, the client SDKs, and Anthropic's libraries are all for calling the Claude API yourself: the developer sends every request and handles every response.

What he has been hand-writing is an agent loop. Three products work at a higher level and provide the agent loop, tool execution, and runtime: Claude Code, the Claude Agent SDK, and Claude Managed Agents. For the parts finder, he can build with the Claude Agent SDK in a process that he operates, or run the agent with Claude Managed Agents in Anthropic's managed infrastructure.